Two separate costs recur on each call of a long Claude API conversation: uploading the history, and the model's processing of it. Prompt caching cuts the second by skipping reprocessing of a cached prefix. The upload is what a message thread removes. Because the thread stores nothing in the cache and the model goes on reading the full conversation, a developer keeps caching turned on and times the thread as an addition to it.